Priya administers Claude Tag for a publishing house. Last month she connected the rights database, and Claude could use it everywhere immediately. Today she added a second API key for the same host, and no channel can use that key.

Both results are expected for a custom connector, Claude Tag's way to connect a service missing from the **Add a connector** list. When it is added from the **Claude's connectors** tab, the starting reach depends on the host:

* **Host not yet on the tab:** the connector is on in every workspace and channel once saved.
* **Host already listed under Custom hosts:** the new credential starts off everywhere until the admin chooses where it applies.

Priya's second key falls under the second rule, so she has to choose its places.